**We're on Microsoft Entra, so I just paste our tenant ID into every MCP server entry, right? Our tenant is GCC High, and this is Claude Desktop on 3P.**

Not for GCC High. In a remote `managedMcpServers` entry with "Bring your own client" OAuth, `oauth.tenantId` is required for single-tenant Entra apps, and it stays blank for multi-tenant apps and for non-Microsoft identity providers. GCC High and DoD tenants are the exception: leave `tenantId` unset and put the tenant's issuer URL in `oauth.authorizationServer`, the array of issuers that the sign-in may use.

```json
{
  "oauth": {
    "clientId": "<client-id>",
    "authorizationServer": ["https://login.microsoftonline.us/<tenant-id>/v2.0"]
  }
}
```

Replace `<tenant-id>` with your own tenant's ID.